**Q: Claude gets a 403 from one Google API even though IAM grants everything it should need. Where in Claude Tag do I add the extra OAuth scope?**

There is nowhere to add it. A Google Cloud identity in Claude Tag's federated agent access always uses this OAuth scope, and no setting changes it:

```
https://www.googleapis.com/auth/cloud-platform
```

On Google Cloud APIs, IAM decides what the credential can do, so permissions there are managed through IAM grants. An API that needs an OAuth scope of its own is different: it answers 403 whatever IAM allows. If the API you're calling is one of those, granting more IAM permissions won't clear the error.